**Q: I came across something called Intapp Celeste on the Claude Marketplace. What is it, exactly?**

Intapp Celeste appears on the Claude Marketplace as a connector, meaning an integration that links Claude to an outside product and supplies tools for working with it. This one gives Claude access to Intapp Celeste products. The listing's tagline reads "Securely, compliantly access Intapp Celeste products", so the description of the access as secure and compliant is the listing's own claim. The Marketplace page is at claude.com/marketplace/plugins/intapp-celeste and carries an "Add to Claude" link. It also names the tools that the connector provides, such as dc_find_records and search_companies.